**A single page-size constant for every list**

In the config file of a media agency's data connector sits one page-size setting, applied to every Claude Compliance API list call. The developer raises it to cut down on round trips, and a call fails with a 400 `invalid_request_error`:

```text
limit: Input should be less than or equal to 1000
```

The `limit` query parameter has no single range across the Compliance API, because each list endpoint defines its own. The number in the message is the maximum for the endpoint that was called, so 1000 should not be assumed to hold elsewhere.

The connector needs a `limit` per endpoint, taken from the parameter constraints on that endpoint's Compliance API reference page. For the failing call, the developer lowers `limit` to the stated maximum or below and resends, since retrying the request unchanged will not succeed.